**The MCP connector in Claude Managed Agents**

The Model Context Protocol (MCP) is a standardized protocol through which an agent reaches external tools, data sources, and services. Claude Managed Agents supports it through the MCP connector, which attaches MCP servers to an agent.

Configuration happens at two moments. When you create the agent, you declare each server by name and URL and give no authentication token. When you create a session, you supply authentication by referencing a vault, a collection of credentials that you register once and then refer to by ID. An agent definition is meant to be reused, so this split keeps secrets out of it. It also lets two sessions of the same agent authenticate to the same server with different credentials.

Claude Managed Agents, and the connector with it, is in beta under the header `managed-agents-2026-04-01`. The beta covers four platforms: the Claude API, Amazon Bedrock, Claude Platform on AWS, and Claude Models on Google Cloud (Anthropic managed). Amazon Bedrock departs from the general pattern in two ways. AgentCore Gateways take the place of MCP server URLs, and the default permission policy for MCP tools is different.

Data retention follows from how sessions work. A session is a stateful resource, and its transcript persists until you delete it. Managed Agents is not eligible for zero data retention (ZDR), with one exception: self-hosted Managed Agents under Legacy ZDR.